**Trading accuracy for seconds at medium effort**

Saving two to three seconds per task cost accuracy in a Claude API latency eval that the Claude Cookbook published on November 2, 2026. Measured against Opus 5.5 at medium effort, which had a 6.2s median and 98.4% correct, one smaller model was 2.2 seconds faster and 2.4 points less accurate: Haiku 5.5. The other was 2.7 seconds faster and 3.9 points less accurate, winning on time by producing much less output despite a lower token rate: Sonnet 5.5. Both also ran at medium effort.